**Recovering the sections that semantic search missed**

A query about "INC-2023-Q4-011" failed when Anthropic's Claude with Google Cloud's Vertex AI course ran it through semantic search alone, which matches by meaning. The same query succeeds once documents holding that rare ID are placed far above documents that overlap with the question only on common words. That ranking, which brings back the relevant sections, comes from the lexical search algorithm BM25.